A message, an error code with its detail, and a request ID are the small parts of an API reply. In Python each part gets a Pydantic class: `Payload` for the message, `APIError` for the code and detail, `Metadata` for the ID. A fourth class adds a status string and gathers the rest.

```python
from pydantic import BaseModel


class Metadata(BaseModel):
    request_id: str


class APIError(BaseModel):
    code: str
    detail: str


class Payload(BaseModel):
    message: str


class APIResponse(BaseModel):
    status: str
    data: Payload
    errors: list[APIError] | None = None
    metadata: Metadata
```

That outer class, `APIResponse`, is the schema for Claude's structured outputs feature when given as `output_format` in the Anthropic Python SDK.